Swimlanes on a Kanban board in the Canopy app can be set to 'none' (the default), 'assignee', 'epic' or 'priority'. The board's name defaults to 'Board', its filter query is optional, and each column has an id, name, status category and sort order, plus an optional colour and an optional non-negative integer `wipLimit`. These are `BoardSchema` and `BoardColumnSchema` in the Canopy build plan in Anthropic's archived `riv2025-long-horizon-coding-agent-demo` repository. With no Create schema for boards, the Zod update shape is written out in full as `UpdateBoardSchema`:

```typescript
export const UpdateBoardSchema = z.object({
  name: z.string().optional(),
  columns: z.array(BoardColumnSchema).optional(),
  filterQuery: z.string().optional(),
  swimlaneBy: z.enum(['none', 'assignee', 'epic', 'priority']).optional(),
});
```